`response.stop_details` in the Claude Python SDK holds what an application needs for fallback credit, the beta (`fallback-credit-2026-07-01`) that bills a retry on another model at cache read prices. On a refused response, `type` equals `"refusal"`, `fallback_credit_token` contains the credit token to send with the retry, and `fallback_has_prefill_claim` indicates whether to try continuing the partial response. Check that the object is present before reading any of them:

```python
details = response.stop_details
if details and details.type == "refusal":
    token = details.fallback_credit_token
```